**Folder says agent, file name says environment. Which wins?** *I dropped `environment_staging.md` into `agents/` by accident.*

The folder wins, so `ant apply` reads that file as an agent. When the command walks a directory, it takes each file's resource kind from the first rule that matches:

1. A top-level `type` field in the file, such as `type: vault`.
2. The directory that the file is directly in: `agents/`, `environments/`, `memory_stores/`, `deployments/` or `vaults/`.
3. A file name that starts with the kind, like `environment_staging.md`. Vaults are excluded from this rule.

Your file name is only the third signal, and the directory matched before it. Move the file into `environments/` to have it applied as a Claude API environment.